Amara designs interfaces for a museum's remote-tour app built in Unity. The developer tells her that Zoom's video library reports events as they happen, and together they must decide how those reports should become changes that visitors see.

They find a recommendation in the Video SDK Unity design guidance of the Zoom Plugin, a partner-built Claude plugin in the anthropics/knowledge-work-plugins GitHub repository: "Convert SDK callbacks into explicit Unity state updates." The callbacks are the event notifications emitted by the Zoom Video SDK Unity Wrapper.

In the plugin's architecture, the SDK event callbacks flow to the Session Manager Script, and the Session Manager is what updates the Unity scene and UI, so it stands where a callback turns into a change on screen. For each callback the app handles, Amara and the developer write down the specific Unity state update it should cause, and the developer implements those updates in the Session Manager.